The "Webinars" list in Claude Academy's Claude for nonprofits collection links to four webinars on claude.com:

- "Claude for nonprofits: an admin's guide to data handling and AI policy"
- "Claude for nonprofits: a staff guide to making Claude useful on day one"
- "Claude for nonprofits: moving your workflow beyond chat"
- "Claude IT setup for nonprofits"